No single day count describes the consideration period for a release under the federal OWBPA. An individual termination, a group reduction in force and a group exit incentive are treated differently, and both the employee's age and the number of people affected bear on the rule. Because of this variation, Step 4 of `/termination-review`, a skill in Anthropic's employment-legal plugin, forbids recalling the number from memory and has Claude research the operative rule, along with state-law analogs or parallel release requirements, citing primary sources and verifying currency.